A build engineer pipes command output through a small filter he wrote to strip the coloring before it reaches his job logs. He would rather tell the tool directly.

The Anthropic CLI (`ant`) has flags for this. Version 2.16.0, released 2026-12-03, added `--color` and `--no-color`. He can pass `--no-color` in the logged job and drop the filter, and `--color` is there for the runs where he wants colored output. The build image needs 2.16.0 or later, because earlier versions predate both flags.

The same upgrade brings an API addition that matters to a colleague who reports on usage: 2.16.0 added the analytics list of projects in the new projects experience. That list arrived as a beta feature.